**Streams that end early in the Claude Agent SDK**

With partial message streaming enabled, the Claude Agent SDK for Python and TypeScript forwards raw Claude API events. A message consists of content blocks, such as text or a tool call. Normally each block ends with `content_block_stop`, and the message ends with `message_delta` followed by `message_stop`. That sequence can be broken. An interrupted turn, a lost connection, and a fallback to a non-streaming request are among the things that cut a stream off mid-message.

Which closing events survive depends on two separate questions.

The first is what kind of block was open. For any block other than a tool call, `content_block_stop` is delivered. An open tool call gets none. If `message_stop` turns up while a tool call's block remains open, the JSON input gathered for that call so far must be treated as incomplete.

The second is why the stream ended. Interrupting the turn yourself still produces a `message_delta`. After a dropped connection or a switch to non-streaming, it can be missing. Code that handles a cut message therefore shouldn't wait for one.

`message_stop` is the dependable signal, because it reaches you before the turn ends. This has been true since Claude Code v2.1.290. In earlier versions a cut stream could end the turn with no `message_stop` at all, and an interface built on stream events could go on showing the reply as in progress. Anyone who sees that behavior after a turn ends should update the SDK: to v0.3.290 or later for TypeScript, or v0.2.164 or later for Python.